**Permanent authorization failure in MCP step-up authorization**

A permanent authorization failure is the outcome a Model Context Protocol (MCP) client records when step-up authorization does not fix a request. Step-up authorization obtains a new access token with more scopes. According to the 2026-07-28 authorization specification, the client then retries the original request with the new authorization no more than a few times. If the request still fails, the client treats the failure as permanent. The limit is stated as "a few times", with no exact number.